Practice sessions in a Spanish conversation tutor grow turn by turn, and each request resends the entire dialogue. The Rust developer wrote a helper that finds the newest block and tags it for reuse, and it breaks whenever the message layout changes.

The helper is unnecessary. For prompt caching on the Claude API, the Rust SDK (the `anthropic` crate, in beta) accepts `cache_control` on the request params as well as on single blocks. Set on the params, it caches up to the last cacheable block.

```rust
use anthropic::types::messages::{CacheControl, MessageParam};

let params = params
    .add_message(message)
    .add_message(MessageParam::user("¿Cómo pido la cuenta?"))
    .cache_control(CacheControl::ephemeral());
let reply = client.messages().create(&params).await?;
```

A breakpoint on one chosen block, such as a `TextBlockParam` in the system prompt, remains available when the developer wants to pick the spot. `reply.usage.cache_read_input_tokens` shows how many tokens were read from the cache.